A typo in a policy name worries Lucía, who manages sign-in for a film festival's screening-schedule agents. If the policy never applies, calls would still succeed and she wouldn't notice. The agents run in a self-hosted Claude Managed Agents deployment, and her Keycloak realm requires the `platform` claim, which only grants carry, in place of the `typ` check that Keycloak doesn't do. A client profile's `jwt-claim-enforcer` executor limits that claim to `managed_agents`.

She can test it by demanding a claim that grants lack. She replaces the executor's claim name, `platform`, with `platform_test`, and has the test agent call a tool in a new session with a vault credential that has every scope. The session's deployment log must have an `answer` of `invalid_request`. Once `platform` is restored, the same call must work. The swap can stop any agent while it is in place.